The MCP reference in the claude-automation-recommender skill, part of the Claude Code Setup plugin, names three methods for connecting MCP (Model Context Protocol) servers in Claude Code:

1. Project config, `.mcp.json`, which works only in that directory.
2. Global config, `~/.claude.json`, which works across all projects.
3. A checked-in `.mcp.json`, which the entire team can use.

The third method is marked as the recommended one, with a tip to commit `.mcp.json` to git so that every teammate ends up with the same MCP servers.